**Claude Opus 4.8 at `medium` is missing steps on our hard planning tasks. Prompt fix or settings fix?**

Settings first. When Claude Opus 4.8 under-thinks a hard workload at `medium`, the first lever is to raise the effort parameter, which controls how much intelligence you get for your token spend. The same holds whenever you see shallow reasoning on complex problems: move effort to `high` or `xhigh` rather than trying to prompt around it. Prompting still has a role, but a secondary one. If you need finer control over how much the model thinks, prompt for it directly.